A developer on a finance team is working out which account a crypto-paid bill should post against. She spots a lookup for payment accounts and assumes that it gives the ID she needs.

The `tres-invoice-bill-matching` skill in the TRES Finance plugin warns against this. It lists the TRES `paymentToInternalAccounts` query as the operation for COA-mapped (chart of accounts) payment accounts. It also states that this query maps wallet to asset on the TRES side, is useful for payout workflows, and is not the source of `depositAccountId` for the `matchApAr` mutation.

That ID is an ERP integration account, the GL account in Xero, QuickBooks Online or NetSuite. The skill reads it from `erpBills.results[].depositAccount.id` or `erpInvoices.results[].depositAccount.id`. When none is pre-set, it queries `integrationAccount(integration: <erpId>, first: 100)` and asks the user to pick among the ASSET-type accounts.